**Precedence of the `open_telemetry` client option**

The `open_telemetry` client option of the Anthropic SDK wins over the environment completely, nested keys included. It is spelled `openTelemetry` in TypeScript, Java and PHP, `OpenTelemetry` in C#, `option.With…()` in Go and `.open_telemetry()` in Rust. A nested key that you omit takes its default value even when its environment variable is set. In this Python client, the content limit is the default 0.75 MB whatever `ANTHROPIC_OPEN_TELEMETRY_TRACES_MAX_CONTENT_BYTES` says:

```python
from anthropic import Anthropic

client = Anthropic(open_telemetry={"traces": {"content_mode": "content"}})
```